**Setting zoom for computer use: two places, by tool type**

The place where zoom is set in Claude's beta Messages API depends on which kind of computer entry is declared. On the single tool `computer_20251124`, the setting is the boolean `enable_zoom`. On the toolset `computer_toolset_20260801`, which declares the whole computer tool family, the setting is nested at `configs.zoom.enabled`. The two forms are shown below, with example display sizes.

```json
{
  "type": "computer_20251124",
  "name": "computer",
  "display_width_px": 1280,
  "display_height_px": 800,
  "enable_zoom": true
}
```

```json
{
  "type": "computer_toolset_20260801",
  "configs": { "zoom": { "enabled": true } }
}
```